**`skillListingMaxDescChars` in Claude Code**

`skillListingMaxDescChars` caps how many characters of each skill's `description` and `when_to_use` text Claude Code shows in the skill listing, which Claude sees each turn. Longer text is cut at the cap. The value is a positive integer, the default is `1536`, and any settings file can hold it. Raise it to keep long descriptions intact at the cost of more context per turn, or lower it to fit more skills under `skillListingBudgetFraction`, the listing's overall share of the context window.

```json
{
  "skillListingMaxDescChars": 2048
}
```